Aisha, who heads a small marketing team, doesn't want to unpack archives or use a terminal. She wants to look over what Claude changed in her team's plugin before she accepts it.

The cowork-plugin-customizer skill from Anthropic's knowledge-work-plugins repository handles this through the file it hands over. After customization, Claude packages the plugin directory as a zip and presents it with the `.plugin` extension so the user can install it directly. According to the skill, presenting a `.plugin` file shows it to the user as a rich preview, where they can look through the plugin files and accept the customization by pressing a button. The skill runs in the Cowork desktop app environment. Aisha browses the files in that preview and presses the button once she is satisfied.